Lucía, an office manager, asks her assistant to reserve a meeting room. It tries, fails, tries the same thing again, and gives up, so she ends up fixing the request by hand. She reports the problem to the developer who runs the room tool.

If that Model Context Protocol (MCP) server returns validation failures as Protocol Errors (standard JSON-RPC errors, caught by the MCP client), her experience matches the chain described in MCP proposal SEP-1303 (created 2025-08-05, Final). The model does not receive the message explaining the rejection and repeats the same mistake. The task fails even though the model could have corrected itself with proper feedback, and the user must intervene manually.

The developer's fix is to report the failure as a Tool Execution Error, a tool result with `isError: true`. SEP-1303 is a historical record, so the current MCP specification should be checked as well.